An IAM user who is renamed gets a different ARN but keeps the same unique ID. That difference matters when reading who created a Managed Agents agent on Amazon Bedrock through the Anthropic Terraform provider. In the `anthropic_beta_bedrock_agent` data source, the ID that survives a rename is `created_by.iam_user_actor.iam_user_id`, while `created_by.iam_user_actor.arn` holds the ARN the user had when the request was made.

```hcl
data "anthropic_beta_bedrock_agent" "lookup" {
  agent_id = "<agent ID>"
}

output "creator_id" {
  value = data.anthropic_beta_bedrock_agent.lookup.created_by.iam_user_actor.iam_user_id
}
```